How little can one test case contain? The author of a board-game rules helper that runs on Claude has only questions and grades so far, and wonders whether a custom adapter must fill in every field before a hillclimb eval report will render.

It does not have to. In the hillclimb state schema (v2), each row of the eval set in `state.json` is an `Example` with this shape:

```ts
{
  id:       string,
  prompt:   string,
  split?:   "train" | "val" | "test",
  tags?:    string[],
  meta?:    { [k]: any },
  attachments?: Attachment[],
  results: { [variant_id]: RepResult[] },
}
```

Only `id`, `prompt` and `results` are required. The rules helper can start with those three and add `split`, `tags`, `meta` or `attachments` later, since the renderer that builds `report.html` shows what is present and hides what is absent.